Someone setting up HIPAA readiness (Anthropic's arrangement for protected health information, or PHI) on Claude in Microsoft Foundry needs both a contact and a reference document. The contact is the Anthropic account team, which takes requests to have the HIPAA configuration enabled on an Azure subscription. The document lists requirements and covered features, is found at https://trust.anthropic.com/resources, and is titled the HIPAA Implementation Guide.